**On Microsoft Foundry, do I send `Authorization: Bearer` to get Claude file metadata, same as on api.anthropic.com?**

The Microsoft Foundry example for Get File Metadata (part of the beta files API reference) authenticates with an `api-key` header instead. It also uses your Foundry resource's own host and an `/anthropic` prefix in the path:

```bash
curl https://$ANTHROPIC_FOUNDRY_RESOURCE.services.ai.azure.com/anthropic/v1/files/$FILE_ID \
    -H 'anthropic-version: 2026-10-21' \
    -H "api-key: $ANTHROPIC_FOUNDRY_API_KEY"
```

Set `ANTHROPIC_FOUNDRY_RESOURCE` to your resource name, `FILE_ID` to the ID of the file, and `ANTHROPIC_FOUNDRY_API_KEY` to your Foundry key. The key goes directly after `api-key:` with no `Bearer` prefix. The `anthropic-version` value, `2026-10-21`, matches the one in the api.anthropic.com example.